**Where to begin with the Agent SDK workshop breakouts**

A newcomer to the breakouts of Anthropic's Agent SDK workshop can begin with a task that is already familiar from the guided demo: the briefing task. Repeating it lets the participant feel the shift from the demo's tour to building an agent out of pre-built components. The breakout that reuses this briefing task, and the recommended first stop for people new to breakouts, is `00-warmup/` under `02-breakouts`.